# Design note: what to review before running the MCP Inspector beyond a laptop

**Context.** A team uses the MCP Inspector, the reference tool for testing and debugging Model Context Protocol (MCP) servers, and wants to run it in a container and on remote machines. Docker and network hosting are both documented Inspector recipes, alongside importing client configs and reviewing MCP Apps.

**Review checklist.** The Inspector's threat model names five areas, and the team reviews each one:

1. **The web backend's token.** Launching the web client prints a URL that carries a per-launch API token.
2. **Docker.** It is a recipe and also a security topic.
3. **Secret storage.** OAuth tokens, OAuth client secrets and stdio `env:` values go into the OS keychain when one is available. Without a keychain (Linux without libsecret or a Secret Service, headless and SSH sessions, Termux, and containers with a mounted volume), they are saved to `~/.mcp-inspector/secrets.json`, unencrypted unless you supply a key.
4. **stdio servers.** These are the local servers whose launch command is passed to the Inspector as arguments.
5. **The `mcpdo` daemon.** `mcpdo` is the experimental connection client: it connects once and then accepts many commands aimed at a named connection.

**Authorization.** The Inspector handles the OAuth flow from beginning to end, including re-authorizing in the middle of a session and loopback callbacks. OAuth work therefore produces tokens that fall under item 3.

**Decision.** A container with a mounted volume is one of the no-keychain cases, so the team will not accept the default there. It will pick among the available alternatives: getting a keychain back, encrypting the file, or keeping secrets in memory only.